**Q: How stable were the scores from seed to seed in the Binder Gauntlet back-test?**

That depended on the program. The screen in Anthropic's Binder Gauntlet skill runs five seeds per program and keeps the best ipSAE, its interface confidence score. In the PD-L1 back-test, several of Protenix's best-of-five values rested on one or two seeds while the others gave near-zero confidence. Natural PD-1 had one seed at 0.85 and four at 0.01. Avelumab's single-chain variable region rested on two seeds and one seed in its two orientations, and BMS-936559 in light–linker–heavy order on one seed. Both ESMFold2 configurations, fast and full, placed every binder they recognised on all five seeds.